An agency shares one OpenTelemetry collector among several business units, and the collector sorts incoming data by a tenant name in each request. The administrator who configures Claude Desktop on third-party (3P) needs the app's exported telemetry to be labeled for her unit.

Routing headers like these belong in `otlpHeaders`. The value is a JSON object that maps each header name to its value:

```json
{"X-Scope-OrgID":"tenant-a","X-Tenant":"agency"}
```

In the configuration, she writes that object as a JSON string. The app reads the key at launch, so users restart after she changes it.

Tenant labels fit this key, but secrets do not. Claude Desktop on 3P regards the value of `otlpHeaders` as routing settings, not a credential, and doesn't encrypt it on the device. A credential goes through `otlpHeadersHelper` or `otlpAuthMode` instead.